A consultant's Claude Desktop normally shows an estimated session spend above the message box, printed by a script her firm installed. Today it is blank in the middle of a long session. The script prints nothing when it receives no cost figure. The firm's administrator searches `main.log` in the logs directory on her laptop for `sessionStatusLine` and finds `runs without the session's cost`.

In Claude Desktop on third-party (3P), the status line program receives session data as input, which can include a `cost` field. This entry means Claude Desktop couldn't read its usage ledger, the local record of cost estimates, so the program ran with no `cost` in its input. The entry gives the cause, which the administrator reads next. If `cost` comes back after a later turn ends or the app regains focus, nothing needs fixing.